Checking tool input in application code is the right approach for some teams moving Messages API requests to Claude Mythos 5.2. The usual replacement for a forced tool call on that model is `tool_choice` `auto` with an explicit instruction and `strict: true` tools, or else JSON outputs. Both strict tool use and JSON outputs are off the table for Claude Mythos 5.2 when the organization has customer-managed encryption keys, known as CMEK. Such an organization still sends `auto` with the instruction, and its own code takes over the validation of whatever input the model passes to the tool.